A developer's invoice-processing service assembles Claude API URLs by joining strings and inserting resource IDs saved in its own database. Some calls fail with a 404 and a body like this:

```json
{
  "type": "error",
  "error": {
    "type": "not_found_error",
    "message": "The requested resource could not be found."
  },
  "request_id": "req_011CSHoEeqs5C35K2UUqR7Fy"
}
```

Status 404 with the type `not_found_error` means the requested resource was not found. Two parts of the request URL need checking: the endpoint path and any resource IDs in it. For the invoice service, logging the final assembled URL would reveal a mistyped path segment or an ID pulled from the wrong database row.

A key that lacks permission for a resource is described by a separate code, 403 `permission_error`. A 404 is also not among the statuses that the SDK retries by default, which are 408, 409, 429, and 500 and above.